**Q: I'm fairly new to TypeScript and I've inherited an MCP server at work. Does Anthropic have a checklist of language habits I should follow in it?**

The mcp-builder skill in Anthropic's anthropics/skills repository has a Node/TypeScript MCP server guide, written for projects already on v1 of `@modelcontextprotocol/sdk`, and it lists seven TypeScript best practices. Enable strict mode in tsconfig.json. Define clear interfaces for all data structures. Avoid `any`, and use proper types or `unknown` instead. Use schemas from Zod, a runtime validation library, to validate external data. Create type guard functions for complex type checking. Always use try-catch with proper error type checking. For null safety, use optional chaining (`?.`) and nullish coalescing (`??`). If you later start a new server, the guide sends you to its v2 counterpart.